**Where to look when learning Claude Platform**

The right resource depends on what a developer is after. Someone who learns best interactively takes the courses at academy.claude.com/courses. A deployable project to extend comes from the starter apps in `anthropics/claude-quickstarts` on GitHub. For an agentic coding assistant, code.claude.com/docs documents Claude Code. A developer who wants code samples and patterns goes to platform.claude.com/cookbook, home of the Claude Cookbook.